**Deletion of data retained for covered models**

Anthropic's covered-model retention policy, effective June 9, 2026, deletes retained prompts and outputs automatically after 30 days. Covered models are Mythos-class models and similarly capable future models that Anthropic designates. There are two exceptions to deletion, both rare: the data has been flagged by Anthropic's automated trust and safety systems, or Anthropic is legally required to keep it.